**Q: My skill produces good output once it runs. Does skill-creator offer anything for tuning when it gets picked up?**

Yes. Deciding when a skill gets used is called triggering, and the `skill-creator` skill in anthropics/claude-plugins-official has a separate script for it, called the skill description improver. It targets the description because that field is what skill-creator calls a skill's primary triggering mechanism.

As for timing, skill-creator presents the improver as something you can run after the skill is done, which matches your situation. It also says the order is flexible, so finishing the skill first is the suggested sequence rather than a requirement.